A strategy director at an industrial company is trimming a two-page profile of a business her team may buy, and she wonders whether the part on how the two companies fit together can shrink to one line. In the Corporate Development (Corp Dev) tear sheet, it cannot. That format belongs to the tear-sheet skill in S&P Global's plugin, in the anthropics/financial-services GitHub repository, and its reference file `corp-dev.md` calls Strategic Fit Analysis "the signature section of the Corp Dev tear sheet." The analysis is required, and the instruction is not to skip or compress it. Its input is the Business Relationships data from S&P Capital IQ, which it uses to map where the target and the acquirer overlap and where they complement each other.